**Should I budget separate handlers for each Claude entry point where users can sign up through our connector?**

One handler is enough. The **Continue with Claude** dialog box can appear in more than one place, such as when someone adds your connector from the Connectors Directory or from a chat suggestion. Wherever it's displayed, the request Claude sends to your authorization server is identical.

That request asks for access to the person's account with you, and it includes `idp_hint=claude` if the person chose **Continue with Claude**. Build the handling once and it serves every place that shows the dialog box. Signing in with Claude is still in beta, so expect that parameters and behavior can change.